Lovable, a platform that builds software from plain-language descriptions, had hosted more than 50 million projects when Anthropic wrote its customer case study on the company. Anthropic reported that projects were being built at a rate of over 200,000 per day. The case study added that the apps people built on Lovable drew more than 600 million visits a month.